Code that waits for a Claude Managed Agents session to go `idle` before submitting the next event is doing unnecessary work. New events can be enqueued whenever they are ready through `client.beta.sessions.events.send()`. What the code should watch for instead are two stop reasons. `requires_action` means a call needs the client's answer, and `budget_reached` means spending has hit the session's cap. Either one narrows acceptance to settle events such as tool results and confirmations. Async tools loosen the first case, where a `user.message` is usually let through.